Steve Neola, Senior Director of Product at Scribd, reported the result of adding Claude-generated descriptions to document pages: "We saw a 7% increase in the users who are viewing it that ultimately come to the site and then sign up and become subscribers." His explanation, quoted in Anthropic's case study on Scribd, Inc., was that "Having the content right there at first glance gives the user more context about the particular document versus having to read through the whole thing."